Whether prompt caching is actually working for a Claude API organization shows up in how much input was read from the cache compared with how much went uncached. The usage endpoint of the Usage and Cost Analytics API, `GET /v1/organizations/analytics/usage`, reports those amounts as `cache_read_input_tokens` and `uncached_input_tokens`. Tokens for creating cache entries belong to neither figure. They have two fields under `cache_creation`, called `ephemeral_5m_input_tokens` and `ephemeral_1h_input_tokens`, and generated tokens are listed as `output_tokens`.